`legal_research_get_deep_research_report` is the tool that fetches the finished Westlaw Deep Research report. The `cocounsel-legal:deep-research` skill in the CoCounsel Legal plugin has Claude call it once status is "complete", passing the identifier returned when the research was started:

```
legal_research_get_deep_research_report(conversation_id)
```

The report itself is the `answer_text` field. The skill describes it as the final output of the research lifecycle and states that no further tool calls are required.